**Q: All our model traffic goes through our own gateway, so I assumed Claude Code doesn't need Anthropic to be reachable. Is that right? We manage it through the Enterprise Admin Console.**

No. Model requests do go from the terminal to your gateway or provider, but your console settings come from Anthropic. Claude Code downloads them each time it starts, and while a developer is signed in to your organization, it won't start if it can't reach Anthropic for that download. A working path to your gateway alone isn't enough, so signed-in developers' computers also need to be able to reach Anthropic when Claude Code launches.